**The `command` field in memory tool input**

`command` is the field inside a `tool_use` block's `input` that tells your handler which Claude API memory tool operation to run:

```json
"input": {"command": "view", "path": "/memories"}
```

A handler dispatches on this value, and it must handle every memory command, including `view`, `create`, `str_replace` and `insert`. The behaviors and return strings Anthropic specifies for each command are recommendations. Claude 4 and later models read whatever text the `tool_result` contains, so your application may send different strings when it needs to.